**A one-time startup notice on an npm install of Claude Code**

When Claude Code was installed globally with npm and the npm global directory isn't writable, auto-update can't work. You learn of it through a notice that appears at startup, and that notice is displayed only once. To find out how to resolve the blocked update, run `claude doctor` in your shell, which prints the fixes available for this case.